**Q: I run a small online shop, and my inbox is mostly people asking where their package is or wanting a different size. Is that the kind of thing Richpanel gets used for?**

Yes. Richpanel, which describes itself as an AI-native helpdesk, names both among its customers' uses in its Claude marketplace listing. Four of the uses it gives concern orders and subscriptions:

- Order tracking and "where is my order" questions
- Returns, exchanges and refunds
- Subscription changes, pauses and cancellation saves
- Order edits, such as address changes and size and color swaps

Package questions fall under order tracking, and a request for another size appears under order edits as a size swap.